`strict: true` on a tool is the setting known as strict tool use on Claude Platform. It shares a grammar pipeline with structured outputs, the feature that makes Claude's response follow a JSON schema, and the same qualified zero data retention (ZDR) terms cover it. Prompts and Claude's outputs are not stored. Only the JSON schema is cached, for up to 24 hours since last use. Restrictions apply to Covered Models.